Rafael, a bioinformatician who uses Claude Code daily, keeps pasting the same long instructions about filtering poor cells into every session that involves single-cell RNA-seq data. He would like a packaged approach installed on his machine instead.

The single-cell-rna-qc skill gives Claude the ability to do this quality control on .h5ad and .h5 files, using scverse best practices with MAD-based filtering. Installing it for Claude Code is a matter of placing files correctly. Rafael downloads the skill's ZIP file. On his own computer, he creates a new folder named single-cell-rna-qc inside `~/.claude/skills/` and unzips the download into it. The result must leave the skill's SKILL.md file at exactly this path:

```
~/.claude/skills/single-cell-rna-qc/SKILL.md
```

To finish, he starts Claude Code and runs `/skills` to check that single-cell-rna-qc appears in the list.